Tomás maintains the backend of an inventory dashboard that appears inside AI chat clients. He has started writing a branch per client so that each one gets tool and resource metadata in the shape it expects, and the branches keep drifting apart.

The MCP Apps SDK has server helpers for this. An MCP App is interactive UI that an MCP server renders inside a conversation, and it can run from one codebase in Claude and in other hosts that support MCP Apps. On the server, he registers tools with `registerAppTool()` and resources with `registerAppResource()`. These two helpers generate each host's metadata, so each tool and resource is registered once for every host. The `ui.domain` value, the sandbox origin the app is served from, still has a format that each host defines for itself.